`worktree.sparsePaths` in Claude Code, which limits a git worktree to listed directories plus root-level files, is particularly useful for subagent worktree isolation. Subagents are parallel Claude instances spawned for subtasks, and each one that runs in a worktree gets a lightweight checkout in place of the full tree. All worktrees in a session share the same `sparsePaths`. When one subagent needs `packages/api/` and another needs `packages/web/`, list both.